**Q: Claude Science connects to lots of public databases. My understanding is that my company is still on the hook for their license terms, including for commercial work. Do I have that right?**

You do. Anthropic states that public databases and other third-party resources are governed by their own licenses and use terms. Organizations are responsible for ensuring that their use, including commercial use, complies with those terms and with their own entitlements.

This applies to a sizable catalog. Claude Science ships with configurable capabilities for common scientific workflows, backed by optional connections to more than sixty scientific databases and roughly 150 curated skills. When a project spans domains, the app plans and routes across them automatically.